**Page-level and field-level tools for long documents**

A page-level or field-level tool is a tool given to Claude through the Claude API that returns only the page or the fields a task needs from a long document. The rest of the document stays out of the model's context, which lowers input tokens. Its risk is extra turns: Claude may spend them fetching content it previously read inline. An eval should check for that. Because adding the tool edits `tools`, introduce it between conversations.